"Opportunity engine" is the third of the scheduled tasks that the Fullstory connector's Claude marketplace listing suggests assigning to Claude. It runs every Monday. Claude compares converters (users who completed a conversion) with drop-offs (users who left before completing it) and ranks fixes by users recovered. The other two suggested jobs are silent-failure watch and bug scoping.